A subtitle-localization agent runs in Claude Managed Agents (CMA) sessions. For puns and idioms, its developer built a custom tool that forwards the line to a second model and pastes the answer back, and she is tired of maintaining that relay.

CMA sessions support an advisor, a model that the agent consults while it works. Enabling it takes no tool definition. It is the `advisor` member of the agent's `multiagent` block, and its value has this shape:

```json
{"type": "enabled", "model": "<advisor model ID>"}
```

She also has to read the advice from the right place. A direct Claude API call with the advisor tool (beta) returns `advisor_tool_result` blocks. A CMA session delivers advice as thread events on the session's event stream instead, so her review screen for translators listens to that stream. The CMA advisor has no `max_uses`, `max_tokens` or `caching` options.